**Returning the output of several tools to Claude Sonnet 5.5 at once**

Suppose Claude Sonnet 5.5, with extended thinking on, asks for two tools in the same turn and your Python code has run both. The two outputs travel together. Build one list holding a block for each call, place that list in one message with the role `user`, add it to the history right after Claude's unchanged turn, and only then call the API again. The blocks in that list have the type `tool_result`.

```python
tool_results = []
for tool_use_block in tool_use_blocks:  # the tool_use blocks in Claude's turn
    tool_result = ...  # output of running this tool
    tool_results.append({
        "type": "tool_result",
        "tool_use_id": tool_use_block.id,
        "content": json.dumps(tool_result),
    })
full_conversation.append({"role": "user", "content": tool_results})
```